**I'm new to this and I assumed Stewdio was only for static things like brand assets. Our team wants an animated demo of our app's interface. Am I wrong about what it covers?**

That assumption is too narrow. According to its listing in the Claude marketplace, the Stewdio plugin is for designing and editing both motion graphics and visual assets. The listing names four kinds of work: product launch animations, feature explainers, animated UI (user interface) demos and brand assets. An animated demo of your app's interface matches the third item directly. Brand assets are on the list too, but they sit alongside animated work, and Stewdio covers editing as well as creating.